When a Claude API external key config is backed by AWS, an example update response shows the ARN of a KMS key, a region such as `us-east-1`, and the ARN of an IAM role such as `arn:aws:iam::111122223333:role/anthropic-cmek`. These values appear as `kms_arn`, `region` and `role_arn`, next to `type` with the value `"aws"`. All four sit inside the `provider_config` object returned by the beta Update External Key endpoint.